**`plugin:<plugin>:<server>`**

`plugin:<plugin>:<server>` is the pattern Claude Code uses to name an MCP server that a plugin declares. The middle part is the plugin's name and the last part is the server's name. A plugin called `my-plugin` that declares a server called `db` produces this name:

```text
plugin:my-plugin:db
```

That string is what the `/mcp` command lists once the plugin is loaded. An `mcp_tool` hook, which is a hook that calls an MCP tool, names the server in the same form.